Port 8080 appears twice when Claude Code is connected to Asana's V2 MCP server, and the two uses must match. One is inside the redirect URL `http://localhost:8080/callback`, which the user registers in their Asana OAuth app. The other is the value passed on the command line when running `claude mcp add`. In the instructions printed by the Asana plugin's `/asana-setup` command, that second value is set with the flag `--callback-port 8080`.